**How generated text and media files are marked**

An application on the Claude API has Claude create an image with the code execution tool and then fetches it through the Files API. If the file is a supported one, it arrives marked, as do supported audio and video files made and retrieved the same way. The developer writes no extra code for this, either when sending requests or when processing responses. For these files the mark is C2PA Content Credentials. For text written by Claude Mythos 5.1 or Claude Fable 5.1, it is Anthropic's text watermark.